`packages` is the package manager configuration of a `cloud` environment in the Claude API (beta, `POST /v1/environments`). It has six optional keys, each an array of strings naming what to install: `apt` for Ubuntu/Debian, `cargo` for Rust, `gem` for Ruby, `go` for Go, `npm` for Node.js and `pip` for Python. Its own optional `type` defaults to `"packages"`. If the network policy is `limited`, `networking.allow_package_managers` has to be `true` for `packages` to be used.

```json
"config": {
  "type": "cloud",
  "networking": {"type": "limited", "allow_package_managers": true},
  "packages": {"pip": ["pandas", "numpy"]}
}
```